Get Google-Managed Data Controls is an endpoint of the Claude API's beta User Profiles API. For one user profile, which is a platform's registration of an end customer, it returns the encryption keys and storage buckets for Claude on Google Cloud's Agent Platform, along with the status of each region.

```
GET /v1/user_profiles/{user_profile_id}/providers/google/data_controls
```